Hana, a platform administrator at an online retailer, is sure that her team once had a vault for a holiday campaign. She fetches the vault list from the Claude API, reads through every page, and cannot find it. A colleague remembers that it was archived in January.

That explains the gap. The beta List Vaults endpoint, `GET /v1/vaults`, omits archived vaults unless asked, because its optional boolean query parameter `include_archived` defaults to `false`. Setting it to `true` adds archived vaults to the results:

```bash
curl "https://api.anthropic.com/v1/vaults?include_archived=true" \
    -H 'anthropic-version: 2026-10-21' \
    -H 'anthropic-beta: managed-agents-2026-04-01' \
    -H "Authorization: Bearer $ANTHROPIC_API_KEY"
```

For her everyday view, where archived entries would only add clutter, Hana leaves the parameter out.